A meal-logging coach stores each chat in a database. When a user corrects yesterday's entry from "two eggs" to "three," the developer overwrites that old message and sends the altered history back to Claude.

Changing earlier turns of a Claude API conversation can be subject to the prefix checks of preserved thinking, so this overwrite needs review. The rules depend on the edit and on the model. At `https://platform.claude.com/docs/en/build-with-claude/preserved-thinking/prefix-checks.md`, the developer can find which edits to earlier turns are checked and on which models the checks run. The page states what a failed check does on each model and how to handle both outcomes. A practical review has three steps: list every way the app rewrites history, compare that list with the checked edits for the model in use, and add the documented handling.